To port a bulk pest-advice writer for a garden-center chain onto a beta feature, a developer runs a find-and-replace that puts `Beta` in front of every batch class. Half the Java file compiles, and the other half refers to classes that can't be found.

The Claude Java SDK's renaming for beta Message Batches (asynchronous Messages API jobs sent through `client.beta().messages().batches()`) applies to result classes only:

| Standard path | Beta path |
|---|---|
| `MessageBatch` | `BetaMessageBatch` |
| `MessageBatchIndividualResponse` | `BetaMessageBatchIndividualResponse` |
| `BatchCreateParams` | `BatchCreateParams` |
| `BatchResultsParams` | `BatchResultsParams` |

So the replace was correct for the variable holding the batch and for the type of each individual response. It was wrong for the params classes, which keep their names without a prefix. The developer restores `BatchCreateParams` and `BatchResultsParams`, then changes their imports to `com.anthropic.models.beta.messages.batches` so that they match the beta client path.